Before handing Claude an access token in exchange for a signed JWT, a connector's authorization server confirms who issued the JWT: its `iss` has to match an issuer that the customer's workspace (their tenant) has registered. The signature is verified against keys fetched from that issuer. Five more values are checked afterward: `typ`, `aud`, `client_id`, `exp` and `jti`. These checks make up identity assertion validation in Enterprise Managed Auth, which is offered on Claude Team and Enterprise plans.